If you want a design spec drafted in Claude Cowork to follow your structure and sound like you, give Claude something to match: place a spec you like in the folder it works from. To learn which parts deserve your attention first at review time, ask Claude to mark its uncertainty by adding the words "flag anything you're not confident about" to your prompt.